**Whatever the page can reach, the script can reach**

Code evaluated inside a webpage can touch that page's cookies and storage and make same-origin requests. For that reason, letting Claude run it through the browser use tool (`browser_toolset_20260801`) comes with four conditions: a session holding no credentials, an active domain allowlist, output regarded as untrusted, and a log of what Claude wrote. What comes back is text, the value of the final expression, and the snippet is an expression rather than a `return` statement. The optional member behind this is `javascript_exec`.